**Q: Who can switch on inference hooks?**

In a Claude Enterprise organization, Owners and Primary Owners can turn inference hooks on and manage them. If you hold neither role, ask someone who does.

Inference hooks is the Enterprise feature that sends every prompt to a policy server your organization hosts, so the prompt can be allowed or denied before Claude generates anything. The compliance team may be the group that inspects content and enforces the policy, but enabling the feature and managing it belongs to those two roles. One setup covers the whole organization, including Claude, Claude Code, and Cowork.